# How to prepare an Amazon S3 bucket for EFS on Claude Platform

These steps outline customer-owned storage for Enterprise Frontier Safeguards (EFS, in beta) when you use Claude Platform and keep the data in Amazon S3. Customer-owned storage means that the workspace's data lands in a bucket in your cloud account.

1. **Decide what the bucket will hold.** On Claude Platform, EFS requires your bucket for Sealed Safety Data, which is the prompts, responses, and model reasoning encrypted in Anthropic's format. You may also use it for Transcripts (readable copies of a prompt and response) and Safety Cases (which your team reviews), but you aren't required to.

2. **Create the AWS resources.** In your own account, make three things: the S3 bucket, an encryption key that encrypts the bucket, and roles through which Anthropic gets access to it.

3. **Connect them.** Use the Claude Console to connect the bucket, key, and roles. If you prefer to work programmatically, the Admin API can register, activate, and attach the bucket. The setup file comes from the Claude Console even on the Admin API route.

4. **Know where access is recorded.** Each time Anthropic assumes one of your roles, your account's logs capture it. AWS CloudTrail is where to look for these calls.

5. **Plan for the bill.** Anthropic adds no charge for customer-owned storage. Your cloud provider does bill you for storage, reads, writes, and key operations, along with any network transfer that applies.